**Blocking LLM gateways in Claude Code**

An admin who doesn't want Claude Code sessions to use an LLM gateway can make Claude Code refuse to start them. The same control also refuses sessions on a cloud provider, Amazon Bedrock for example, and it works on Claude Code v2.1.285 or later. In a managed settings file or MDM policy, list only `"anthropic"` under the `allowedProviders` key:

```json
{ "allowedProviders": ["anthropic"] }
```